**Code review: a trace file for the built-in hillclimb adapter**

A developer submitted this trace for a hillclimb eval, in which the built-in adapter reads run data and a renderer produces `report.html`. The file was saved as `traces/case-7.json`.

```json
[
  {"role": "user", "content": "Plot monthly sales."},
  {"role": "assistant", "content": "Called make_plot and got plot.png. Done."}
]
```

**Comment 1: split out the tool activity.** The built-in adapter treats `traces/<id>.json` as a `Turn[]` list exactly as written, where a `Turn` is one transcript entry in hillclimb state schema v2. Each tool call gets an entry of its own, and so does each tool result. Here both are folded into assistant prose.

**Comment 2: use the tool roles.** The allowed roles are `system`, `user`, `assistant`, `tool_call` and `tool_result`. Both `role` and `content` are mandatory. On tool turns `content` is the pretty-printed args or result, and markdown is for the other three roles.

**Comment 3: attach the plot.** Generated plots and files written by the model go in `attachments` on the turn that produced or consumed them, and the report draws them under that turn's content.

The revised trace:

```json
[
  {"role": "user", "content": "Plot monthly sales."},
  {"role": "tool_call", "name": "make_plot", "content": "{\n  \"period\": \"monthly\"\n}"},
  {"role": "tool_result", "content": "{\n  \"file\": \"plot.png\"\n}",
   "attachments": [{"kind": "image", "ref": "plots/plot.png"}]},
  {"role": "assistant", "content": "Here is the **monthly** plot.",
   "thinking": "The plot was saved, so I can summarize."}
]
```

**Comment 4: optional fields.** `name`, `thinking` and `attachments` can all be omitted under the schema. `name` records which tool a tool turn refers to, and `thinking` carries the assistant's extended thinking, which the reader can expand or collapse.